A prospect's file may lack the custodian/provider, the statement/export date, a share quantity, a value, a cost basis or a fee. Anthropic's Claude for Financial Advisors plugin marks each such gap with one fixed phrase in the analyst handoff template of its prospect-intake skill. If a holding's cost basis is missing, for example, the Cost Basis cell reads "— not shown on file provided".